**Routing Transcripts and Safety Cases with the Admin API**

To have Transcripts and Safety Cases delivered to your Google Cloud Storage bucket along with Sealed Safety Data, the Admin API attach request needs one more field next to `safeguards_storage`. It takes type `external` and repeats the bucket's External Storage `id`, such as `estrg_01SDCCSbTxrXDpWc1phhtcfK`, within that one workspace update. Claude Console users know the option as **Safety Case and Transcript storage**; the API name is `inference_data_privacy.transcripts_storage`. It is part of Enterprise Frontier Safeguards (EFS), a Claude Platform beta.